Kwame, a curriculum designer at a training company, sees a banner in his personal Claude Pro account saying it must move to his employer's workspace. He has months of chats and projects there and wants to keep them.

His employer has started a domain claim, a Claude Enterprise feature that migrates personal accounts on a verified company domain. During the 30-day window, Kwame can sign in and pick one of two options:

- **Merge and join** brings existing chats, projects, files and memory into a new account within the Enterprise workspace.
- **Join fresh** starts a clean Enterprise account.

Merge and join is the one that keeps his work. There is an exception for organizations with HIPAA readiness or customer-managed encryption keys (CMEK) turned on. They can still claim their domain and people are notified as usual, but everyone can only join fresh, and nothing from personal accounts moves over.